Before his team borrows ideas from a demo agent, a security reviewer asks where the checks sit that stop it from running arbitrary shell commands or touching arbitrary files. The demo is riv2025-long-horizon-coding-agent-demo, Anthropic's archived repository from AWS re:Invent 2025.

Its design is hook-based security. Every Claude SDK tool call goes through `PreToolUse` and `PostToolUse` hooks, checks that run before and after a tool call, and both are defined in `src/security.py`. Bash commands pass through `bash_security_hook`, and file operations pass through `universal_path_security_hook`. The repository's onboarding guide describes this as the single enforcement layer and says that no other code path can bypass it.

The README adds a caution. No security patches will be made, and adopters should review the IAM policies, the command allowlist and the test-verification gates against their own threat model before deploying to an account with real workloads or data.